# Handover sheet: two owners, one self-hosted environment

Priya operates the Linux server and Tomas develops the agent. They are setting up a self-hosted sandbox for Claude Managed Agents on the Claude API (beta header `managed-agents-2026-04-01`), so that the agent's tool calls execute on Priya's server. Tomas already has an agent ID. The work passes between them in this order.

**1. Tomas creates the environment.** He may use the Claude Console's Environments page, choosing **Self-hosted** under **Hosting**, or call `client.beta.environments.create(name="self-hosted", config={"type": "self_hosted"})` in Python and note `environment.id`.

**2. Tomas generates the environment key.** This credential lets the worker authenticate to its queue. No API call issues it, so he opens the environment in the Console and clicks **Generate environment key**. Were the team using Managed Agents through a cloud platform, a Console key would not work and the worker would use that platform's credentials.

**3. Priya configures the server.** She exports both values, installs the `ant` CLI and starts the worker, the process that polls the environment's queue:

```bash
export ANTHROPIC_ENVIRONMENT_KEY="sk-ant-oat01-..."
export ANTHROPIC_ENVIRONMENT_ID="env_..."
curl -fsSL https://platform.claude.com/install/ant.sh | sh
sudo mkdir -p /workspace && sudo chown "$USER" /workspace
ant beta:worker poll --workdir /workspace
```

**4. Tomas verifies the connection from his laptop.** With `ANTHROPIC_API_KEY` set to his Claude API key and `environment_id` holding the ID, he runs:

```python
client = anthropic.Anthropic()

stats = client.beta.environments.work.stats(environment_id)
print(f"workers_polling={stats.workers_polling}")
```

A value of at least 1 shows that Priya's worker is connected.

**What is never handed over.** The Claude API key stays on Tomas's machine, where he creates sessions and reads stats. On the worker host, the agent's own tool calls could read it.